A data engineer at a logistics company sits down to create a credential for a nightly job. He expected to be able to make it permanent, but that choice cannot be selected, and he cannot enter as long a lifetime as he wanted. He wonders whether something is broken.

This is how the Claude Console behaves when an organization has a maximum expiration policy for API keys, which is a cap on how long a key may last. With such a policy in place, the Console limits both the presets and custom durations to the policy maximum, and the Never option is unavailable.

The Console's standard choices are a preset (3 hours, 1 day, 7 days, or 30 days), a custom duration, or Never. Under his company's policy, the engineer picks a preset or custom duration that falls within the maximum when he creates the key.